**Do new Claude organizations come with customer-managed encryption already enabled?**

*We just signed up and I created a KMS key on day one, expecting to plug it straight in.*

There's a step before that. Customer-managed encryption keys (CMEK), which let Anthropic encrypt certain data at rest with a key you keep in your own cloud, are an optional feature. To have it turned on, contact your Anthropic account team; the organization needs to be eligible. Setup then requires the right role: Organization Admin on Claude Platform, Admin on Claude Platform on AWS, Owner or Primary Owner on Claude Enterprise, or Claude Admin (`roles/claude.admin`) on Claude Models on Google Cloud (Anthropic managed).